**Q: First tool loop with Claude Fable 5.1 in Python. How do I know when to stop looping, and what do I store from each reply?**

Store the whole reply, then look at the stop reason. With the Anthropic Python SDK, inside your `while True:` loop and after the API call returns `response`:

```python
messages.append({"role": "assistant", "content": response.content})
if response.stop_reason != "tool_use":
    break
```

Appending `response.content` directly puts the assistant turn into the history exactly as it was returned, with its thinking blocks included. Don't filter or rebuild it. A `stop_reason` of `"tool_use"` means there are tool calls to run and answer, so the loop continues. Any other value ends it. The append comes before the check, so the final turn is recorded too.